Claude Code cloud sessions, a category that includes Claude Tag channel sessions, execute inside cloud environments and not on the computers of the people who start them. As a result, a managed settings file deployed to a user's device, or a shell profile on that device, has no effect on the OpenTelemetry (OTel) export of those sessions. For sessions in Anthropic-hosted environments, the telemetry variables belong in server-managed settings or in the cloud environment's own variables. Of the two, only the environment's variables reach Claude Tag sessions.